**Q: Does a `cache_control` marker cost anything when it never gets a hit? Our translation endpoint starts each prompt with unique source text.**

Yes. On the Claude API, the marker causes a cache write, and writes carry a premium. The benefit comes only when a later request reads the entry, which requires a matching prefix. If the first 1K tokens differ on every request, as they do with a long unique text at the start, no reusable prefix exists. You would pay the cache-write premium each time and get zero reads. Leave `cache_control` off for prompts of that shape.